# How to Start Using an Interactive Connector in Claude

Interactive connectors show a live app, such as a dashboard or task board, inside a Claude conversation. Setting one up takes four steps.

1. Go to Claude's Connectors Directory.
2. Look for the "Interactive" badge, which marks connectors with this capability.
3. Connect the one you want and authenticate.
4. Start a conversation and ask Claude about something the connector handles.

The interactive elements appear automatically when they are relevant. They are on by default once the connector is enabled, so there is no additional setup, and they use the same permissions you granted when you connected the tool.

**What carries the badge.** Current interactive connectors include Amplitude for analytics dashboards, Asana for tasks and project boards, Box for documents and files, Canva for creating and editing designs, Clay for contacts and outreach, Figma for reviewing and annotating designs, Hex for data and notebooks, and Slack for drafting and sending messages.

**What you can do once it opens.** You can work with the elements directly: filter, sort or drill into data; toggle settings, check boxes or make selections; expand and collapse sections; and confirm and execute actions such as mark complete, send or save.

**If the first attempt fails.** When nothing appears, confirm that the connector is connected and enabled for the current conversation, then try a new conversation with a question the connector handles. When the interface appears but ignores your clicks, check your internet connection and refresh the page or restart Claude Desktop. Disconnect and reconnect the connector if the problem continues.